Mei keeps a cache of JSON records from several services at a game studio. The records land in one store without labels, and her parser needs a dependable way to recognize the ones that describe AI agents.

Those records come from Get Agent, the beta Managed Agents endpoint of the Claude API called as `GET /v1/agents/{agent_id}`. It returns a `BetaManagedAgentsAgent` object, which is a Managed Agents `agent`. The object carries a top-level `type` field with the value `"agent"`. An excerpt of the example response:

```json
{
  "id": "agent_011CZkYpogX7uDKUyvBTophP",
  "name": "My First Agent",
  "type": "agent",
  "version": 1
}
```

Mei routes on the top-level `type` only. Nested parts of the same object have their own `type` fields with other values, such as `"url"` for an MCP server entry and `"custom"` for a skill entry.